**My MCP server lives under `/mcp`. Where does that path go?**

*I figured I'd append it to the upstream URL in the tunnel proxy's `routes`, like `http://10.0.0.5:3000/mcp`.*

Leave it out of the config. The MCP tunnel proxy (Claude Platform, research preview) rejects an upstream containing a path when it loads its configuration, with this error:

```
invalid upstream (must be scheme://host:port)
```

Write the upstream as `http://10.0.0.5:3000` and put `/mcp` in the request instead. The proxy chooses a route from the hostname only, then forwards the request path and query string unchanged to the upstream MCP server, so a request for `/mcp` arrives there as `/mcp`. Because paths play no part in matching, two different upstreams need two different hostnames.